**Q: I've had the same Hotmail address forever and I don't have an IT department. I figured Claude's Microsoft integration was only for company accounts. Am I out of luck?**

You can use it, provided you're on a Free, Pro, Max, or Ultra plan. On those plans, Claude's Microsoft 365 connector accepts a personal Microsoft account, such as an Outlook.com, Hotmail, Live, or MSN account, and no administrator has to set anything up. A personal account connects two services: Outlook and OneDrive.

The exception is Team and Enterprise plans, which support work or school accounts only, so a Hotmail address can't be connected there. To connect a personal account, use Claude on the web.